**Daily Claude Code metrics for productivity analysis and dashboards**

To analyze developer productivity, or to build a custom dashboard on Claude Code usage, an organization can pull daily aggregated usage metrics for its Claude Code users from the Claude API. Those metrics come from this request:

```
GET /v1/organizations/usage_report/claude_code
```

The beta organization API reference files it under Usage Report and calls it Get Claude Code Usage Report.